**`predefined_agents` takes the ID of an agent that already exists**

`subagents.predefined_agents` lists previously created agents that a lead agent can delegate to in Claude Managed Agents (beta), so the subagent is created first. With `research_agent` already saved on `claude-haiku-5-5`, the Python code for the lead is:

```python
lead_agent = client.beta.agents.create(
    name="lead",
    model="claude-opus-5-6",
    tools=[{"type": "agent_toolset_20260401"}],
    multiagent={
        "type": "multiagent_20261001",
        "subagents": {
            "type": "enabled",
            "predefined_agents": [{"type": "agent", "id": research_agent.id}],
        },
    },
)
```

A session that references `lead_agent` comes last. Lead and subagent are free to run different models, as they do here. The `multiagent_20261001` type isn't available on Amazon Bedrock.